An internal setup form at a karaoke-lyrics company offers every location that Google Cloud has. Its author wants the menu trimmed to the choices that Anthropic accepts for a bucket, plus a line of help text on what the choice affects.

The bucket is for customer-owned storage, part of Enterprise Frontier Safeguards (beta) on Claude Platform, which holds a workspace's Sealed Safety Data in the customer's cloud account. The accepted values appear in the Claude Console: open the **Connect storage** dialog and read the **Google Cloud region** list. The value must be a single region, not a dual-region or multi-region, and Anthropic recommends `us-east5`.

The help text should promise little. The region determines where the cloud provider stores the bucket's objects. Model inference stays where it was, and so does Anthropic's processing of the data.